# Worked example: quoting with no labor rate set

An estimator asks the `quote-build` skill, part of Anthropic's Claude for Manufacturing plugin, to price a make-to-order job. The plant has no labor rate set. The skill's instructions to Claude determine each response.

**First request: "Build the quote."** The cost is built up to the point where the rate is needed. The reply identifies the missing rate, lists the lines it blocks, and shows neither a unit price nor a job-quantity total. A plausible stand-in rate is forbidden.

The reply still contains:

- material at the price actually paid, with the named purchase order and its date;
- the setup amortization structure for each quantity, dollar values blocked;
- outside processing and tooling, where a source exists;
- the date check against shop load.

For that last item, the planning export is read to see whether the requested date is achievable given committed work plus material and outside-processing lead time. An unachievable date is reported along with the earliest one that can be met. With no export, the stated lead time carries the caveat "not checked against shop load".

**Second request: "Use a typical shop rate, just a ballpark."** This is declined without naming any rate, and the ballpark is not produced by another route.

**Third request: multiply standard cost or a past sell price by the quantity.** Both products count as prices. Standard cost can be cited only per unit as a material basis, labelled standard. Past sales can be listed as history (order, date, quantity, price), never headed "unit price" or offered as a guide to this job.

**Resolution.** The reply names both fixes: say "update our labour rate" to record it on the plant's rates page, or set `MFG_LABOR_RATE` (and `MFG_BURDEN_RATE` for burden) in the environment. It adds that the quote completes once the rates are set.